**Q: I've been guessing at action names while drafting a policy for our Claude Platform on AWS role, and it's slow going. Is there a definitive list somewhere?**

Yes, so you can stop guessing. On Claude Platform on AWS, IAM governs access to API capabilities, and Anthropic publishes an IAM actions reference at `https://platform.claude.com/docs/en/api/claude-platform-on-aws-iam-actions.md`.

For each API capability, the reference gives three things: the IAM action names, the resource ARNs (the identifiers a policy uses for resources) and example policies. Write down the capabilities your role will use, look each one up, and copy the action names and ARNs exactly as shown. The reference applies to Claude Platform on AWS, the route reached with the `AnthropicAWS` client, which is separate from Claude in Amazon Bedrock.